After your application runs the browser actions Claude requested through the browser use tool, it reports back in a `user` message in its next Messages API request. Each `tool_use` block gets exactly one answer, tied to the call through `tool_use_id` and repeating the call's `toolset_name` value, `"browser"`:

```json
{
  "type": "tool_result",
  "tool_use_id": "toolu_01UvHU5cDyTZ2vXKf5wCkPqR",
  "toolset_name": "browser",
  "content": [
    { "type": "text", "text": "button \"Search\" [ref_4]" }
  ]
}
```

These answers are `tool_result` blocks.